**Claude Haiku 4.5, `thinking` type `enabled` with a budget. Can I force a tool call?**

No. That setting is manual extended thinking, the legacy mode written as `thinking: {"type": "enabled", "budget_tokens": N}`, and the Claude API supports just two `tool_choice` values with it:

- `tool_choice: {"type": "auto"}`, which is the default
- `tool_choice: {"type": "none"}`

Forced tool use is therefore unavailable while manual extended thinking is on. The restriction belongs to the thinking mode, so it holds on any model running it. Adaptive thinking (`thinking: {"type": "adaptive"}`) accepts forced tool use except on certain models, but Claude Haiku 4.5 (`claude-haiku-4-5-20251001`) offers manual extended thinking only, so switching modes isn't possible there.